**Tidying up old test uploads: can the Claude Java SDK list and remove files?** *After a week of experiments I've got a pile of PDFs uploaded through the Files API. I'd like to see what's there, inspect a few, and get rid of the junk.*

It can. Alongside `upload`, `client.files()` in the Claude Java SDK offers four more methods:

- `.list()` lists your files.
- `.retrieveMetadata(String fileId)` gets the metadata for one file.
- `.download(String fileId)` downloads a file.
- `.delete(String fileId)` deletes a file.

For your cleanup, start with `client.files().list()`, look closer with `retrieveMetadata`, and call `delete` with the ID of each file you no longer want. All but `list` take the file ID as a `String`. The Files API is out of beta, so send no beta header, and make sure you're on SDK 2.56.0 or later.